While reviewing a pull request for an online tutoring app, an engineer spots an unfamiliar dated string, `managed-agents-2026-04-01`, attached to the requests. A colleague added it so that the tutor could keep talking with a student while a slow code-grading tool runs. The reviewer asks whether it can be deleted as clutter.

It has to stay. The string is a beta header. On the Claude API, beta headers give access to experimental features and new model capabilities before those become part of the standard API.

The tutor relies on async tools in Claude Managed Agents, which let the agent respond to messages during its tool calls. That feature is in beta on select models, including Claude Opus 5.6 and Claude Haiku 5.5, and `managed-agents-2026-04-01` is its required header. The session itself is created with `async_tools` set to `{"type": "enabled"}`.